Setup scripts and SessionStart hooks cover different jobs in Claude Code cloud sessions. A setup script, the Bash script attached to a cloud environment, provisions the VM itself, adding toolchains and CLI tools that aren't pre-installed. A SessionStart hook, defined in a settings file, handles project setup that should happen everywhere, both in the cloud and locally. Running `npm install` is a typical task for the hook.